**Questions and answers: list endpoints in Anthropic's Compliance API**

*In what order does the Compliance API list chats?*
`GET /v1/compliance/apps/chats` sorts by the `order_by` key, chronologically and in ascending time. Ties are broken by id. The endpoint returns chat metadata and has filtering for targeted compliance review.

*How far does the list of local sessions reach?*
`GET /v1/compliance/apps/sessions/local` covers the organizations the key may read. A single session is available at `GET /v1/compliance/apps/sessions/local/{local_session_id}`, and adding `/messages` to that path reads the session's transcript, which by default starts with the oldest entries.

*What appears in the list of remote sessions?*
`GET /v1/compliance/apps/sessions/remote` lists Cowork sessions that run in Anthropic-managed cloud environments, which is what the API means by remote sessions. It too spans the organizations the key may read.

*Whose Artifacts does List Code Artifacts return?*
`GET /v1/compliance/apps/code/artifacts` defines its scope by ownership. It lists Artifacts owned by organizations under the parent organization.

*Are there lists that apply to just one project?*
Two endpoints take a `project_id` and list what belongs to that project:

```
GET /v1/compliance/apps/projects/{project_id}/attachments
GET /v1/compliance/apps/projects/{project_id}/collaborators
```

The attachments endpoint lists the project's attached files and documents. The collaborators endpoint lists the users, the groups, and the organization-wide grants on the project.